Tool arguments in the Model Context Protocol (MCP) are objects, while servers may return any valid JSON. That difference shapes what SDK maintainers are asked to change by proposal SEP-2106 (created 2026-01-06, Final). On the result side, the `type: "object"` constraint is dropped so every valid JSON Schema fits, and this applies to the SDK's `outputSchema` types. On the argument side, `type: "object"` stays but extra JSON Schema properties of any kind are admitted, which is the update for `inputSchema` types. Later protocol changes are not reflected in the proposal.